**When does Claude Code move my Fable 5.1 setting to `fable`, and will it tell me?**

*A friend on Max saw "(auto-updated)". I'm on a Team plan and saw nothing.*

Timing differs by plan for a `claude-fable-5-1` model saved in user settings. On Pro, Max, or Ultra, the change to the `fable` alias happens the first time you run Claude Code v2.1.321 or later, and the startup model line in the terminal can display `(auto-updated)` once. On Team or Enterprise, Claude Code waits for your organization's settings, so the move may happen at a later startup or not happen at all. If it does, it takes effect from the next session and no `(auto-updated)` line appears. Run `/model` to check.